A pull request at a language-tutoring startup, which reaches its lesson library from claude.ai, swaps several single-file mounts for one folder mount, `./data:/data`, on the container that forwards requests.

The reviewer should reject it. In the Docker Compose stack for an MCP tunnel in Claude Enterprise, that container is the proxy, `mcp-proxy`, and it must not read the certificate authority (CA) key or the connect token. Mounting more of the `data` directory is therefore off limits. The service gets exactly three read-only files: its config, its certificate and its key.

```yaml
mcp-proxy:
  image: ${PROXY_IMAGE:?}
  command: ["-config=/etc/mcp-gateway/config.yaml", "-tunnel-domain=${TUNNEL_DOMAIN:?}"]
  volumes:
    - {type: bind, source: ./config/mcp-proxy.yaml, target: /etc/mcp-gateway/config.yaml, read_only: true, bind: {create_host_path: false}}
    - {type: bind, source: ./data/tls.crt, target: /data/tls.crt, read_only: true, bind: {create_host_path: false}}
    - {type: bind, source: ./data/tls.key, target: /data/tls.key, read_only: true, bind: {create_host_path: false}}
```

The excerpt also shows the two flags that the proxy runs with: its config path and the tunnel domain from `.env`.